Just after installing a new provider version, Annika tries to inspect what Terraform has recorded about an agent. One command prints nothing and another fails, and she fears the record is damaged.

This is expected when moving the Anthropic Terraform provider from 0.1.0 to 0.2.0 (2026-12-15). State needs no action, because the provider upgrades state from 0.1.0 by itself. Until the first `apply` or `apply -refresh-only` with 0.2.0, though, `terraform state show` shows nothing for a resource from 0.1.0, and `terraform show` fails.

That first apply is one-way: there is no way back to 0.1.0 after it. Annika's team might want to roll back, so she keeps a copy of the state file first and then runs:

```sh
terraform apply -refresh-only
```